**Q: Canva-creator boutique example: what are the steps, in order?**

There are four stages in the "Retail Boutique Brief → Campaign" worked example, which belongs to the canva-creator skill in Anthropic's small-business plugin. Stage 1 is a posting calendar that Claude presents for approval. Stage 2 is Canva asset generation, where the designs for the social posts are created and exported as previews. Stage 3 is caption drafts, one for each post. Stage 4 is HubSpot staging, where Claude creates the campaign and queues the posts. In the example, the boutique owner approves the calendar, the exported previews and the captions before Claude moves to the next stage each time.